**The `admin` profile is the only one I've ever made in the `ant` CLI, so there's nothing to switch back to. How do I drop admin access after using the Claude Admin API?**

Run `ant auth logout --all`. It revokes the tokens on the server and removes every profile and credential, so `admin` doesn't remain the active profile.

People who have another profile take a different path: they reactivate whichever one was active before the admin sign-in, such as `ant profile activate default` when it was `default`.

In both cases the environment of your admin shell still needs undoing. The simple option is to close that shell. To keep working in it, unset `ANTHROPIC_AUTH_TOKEN`, and set `ANTHROPIC_API_KEY` again if you use it.